`provider_config` on an `anthropic_external_key` resource becomes unchangeable as soon as any workspace uses that key. The attachment is equally fixed: in the Anthropic Terraform provider, a key attached to a workspace can't be detached or replaced. If you need a different encryption key, the route is to create a new workspace that uses the new key.